The MCP client in Claude Code is able to connect to several MCP (Model Context Protocol) servers, each reaching its own outside service. Combining servers that match a development process lets Claude work with the tools a team already has. One possible setup uses a Sentry server to fetch production error details, a Jira server to read ticket requirements, a Slack server to notify the team when work is complete, and custom servers for internal tools and APIs.